**Q: If the daily cert renewal on my Claude Enterprise MCP tunnel keeps succeeding, can I assume the CA behind it is still valid?**

No. The daily renewal, used with the setup token and **Your own CA** options, signs a new server certificate with the install's certificate authority (CA), but it doesn't check when that CA expires. A successful renewal tells you nothing about the CA's remaining lifetime, and requests through the tunnel fail when the CA expires.

Check the CA separately on the tunnel's page, which an Owner or Primary Owner opens from **Organization settings > Tunnels** in claude.ai. Replace a CA that setup created before its expiry date. Replace your own CA more than 90 days early.